**Timeline of a paced Canva run on an Enterprise account**

This sequence shows how the pieces of the Canva Connect API reference in canva-creator, a skill in Anthropic's small-business plugin, fit together over one run.

**Pre-flight.** Claude estimates the load. Total designs equal the number of Canva-bound rows times the candidates per row, which defaults to 3. Total API calls are roughly five times the design count, and generation time in minutes is roughly the design count divided by 12.

**Template lookup.** Brand templates, readable only on Enterprise, are listed with `GET /brand-templates?query={keyword}&ownership=organization`. Claude keeps those whose `title` contains the asset-type keyword, such as "story", "square post" or "email header". It notes `id` for autofill, `thumbnail.url` for a preview and `dataset[].label` for the names of the fillable fields.

**First row.** The skill's Stage 3 generates 3 candidates for one row at a time. Each design costs about 5 calls: one `POST /autofills`, one `POST /exports` and around three polling rounds.

**While jobs run.** Claude polls every 3-5 seconds. The reference warns that polling faster uses quota and does not finish jobs sooner.

**Export.** PNG is the recommended type for every channel, with these dimensions:

| Channel | Dimensions |
|---|---|
| Instagram feed | 1080×1080 (square) |
| Instagram story / Reels cover | 1080×1920 |
| Facebook feed | 1200×630 |
| Email header | 600×200 |

**Between rows.** A 30-second gap precedes the next row. The reference calculates this pacing as 12 designs per minute. That is below its safe ceiling of about 15-20 designs per minute, which in turn leaves headroom under Canva's hard limit of 100 requests per minute per token.